# Reading and writing in the Taskaid connector: a comparison

The Taskaid connector, which links Claude to the Taskaid task management and day-planning workspace, provides eight tools. Four have names that begin with `save_`, three begin with `view_`, and one begins with `search_`:

```
save_comment
save_list
save_plan
save_task
search_tasks
view_lists
view_plan
view_task
```

The capabilities that Taskaid's Claude marketplace listing describes divide in a similar way, between looking at content and changing it.

| Item | What Claude can read | What Claude can change |
|---|---|---|
| Tasks | Search by state, list, text or day; open one task in full, with its note | Create tasks and update them |
| Lists | The user's lists and the notes attached to them | Create a list, give it a new name, or alter its note |
| Day plans | The plan for a given day | Write a plan or edit one |
| Comments | No separate reading capability is listed | Add a dated comment to a task; correct a comment of its own |

Two details in this table are easy to miss. Searching has four possible criteria, so a person can ask Claude for tasks in a particular state, tasks in a named list, tasks containing certain words, or tasks tied to a given day. Comments carry a condition on editing: the correction that Claude can make is to one of its own comments, and each comment that it adds is dated.